A marine-research institute installed the Claude Enterprise MCP tunnel stack with Helm. Its new buoy-data MCP server has an address in `100.64.12.0/22`, which the stack's proxy, `mcp-proxy`, doesn't allow by default. The existing `values.yaml` already contains an `upstream` block for TLS.

Three steps open the range. First, list the narrowest range that covers the server in `upstream.allowed_ips`, along with each private range the other servers still use, because the list replaces the defaults. Second, merge those lines into the existing block without creating a second `upstream` key:

```yaml
gateway:
  config:
    upstream:
      tls:
        include_system_cas: true
      allowed_ips:
        - 10.0.0.0/8
        - 100.64.12.0/22
```

On Helm the lines are indented under `gateway.config`; on Docker Compose they go at the top level of `config/mcp-proxy.yaml`. Third, apply the change so that the ranges come into use.